A Makefile for an aquarium's exhibit-guide chatbot defines one shared variable of options and hands it to both the provisioning target and the certificate-refresh target. The maintainer suspects that some options belong to only one of them.

The setup component of MCP tunnels on Claude Platform (research preview) gives each subcommand its own flag set. `setup init`, which provisions the tunnel, has five flags. `setup renew-cert`, which reissues the server certificate, has three.

| Flag | `setup init` | `setup renew-cert` |
| --- | --- | --- |
| `--api-url` | Yes | No |
| `--tunnel-id` | Yes | No |
| `--output` | Yes | Yes |
| `--cert-duration` | Yes | Yes |
| `--token-version` | Yes | No |
| `--renew-before` | No | Yes |

Only `--output` and `--cert-duration` belong in the shared variable. The API URL, tunnel ID and token version move to the provisioning target, and `--renew-before` moves to the refresh target, whose command makes no API calls.